**A teammate told me the left-button mouse tools in Claude's browser toolset all use one common config type for overrides. Is that how it's set up?**

Not quite: in the Claude Messages API, each of these browser tools has a config-override object of its own, named after the tool. The pairings are:

- `left_click` uses `BrowserLeftClickConfig`
- `left_click_drag` uses `BrowserLeftClickDragConfig`
- `left_mouse_down` uses `BrowserLeftMouseDownConfig`
- `left_mouse_up` uses `BrowserLeftMouseUpConfig`

The tab-listing tool follows the same naming pattern, with `BrowserListTabsConfig` holding the config overrides for `list_tabs`. These config objects are separate types from the tools' input types, such as `BrowserLeftClickInput`, which describe the input of an individual call.